Matching an organization's enforced settings to its entry in the organizations list is a direct comparison: the `uuid` from List organizations equals the identifier in the settings response. Comparing it with the `org_`-prefixed identifier on chat, project, or Activity Feed records is a different matter, because that is another form. The bare-UUID field is the top-level `organization_id` of the effective organization settings response in Anthropic's Compliance API, where it appears beside `type` (`effective_organization_settings`), `settings`, and `api_keys`.